The Update Session endpoint for Managed Agents (beta) on Google Cloud (Anthropic managed) is:

```
https://claude.googleapis.com/v1/projects/$ANTHROPIC_GOOGLE_CLOUD_PROJECT/locations/global/workspaces/$ANTHROPIC_GOOGLE_CLOUD_WORKSPACE_ID/invoke/v1/sessions/$SESSION_ID
```

A `POST` to it changes an existing session, such as its `title`. The host is `claude.googleapis.com`, and three variables fill the path: the Google Cloud project, the workspace ID and the ID of the session being updated. The location segment is the literal value `global`.